**"Fast mode is currently unavailable" with a gateway key in Claude Code**

Suppose your organization's LLM gateway issued you a key, you put it in `ANTHROPIC_API_KEY`, and `ANTHROPIC_BASE_URL` holds the gateway address. Running `/fast` in Claude Code may return `Fast mode is currently unavailable`. The reason is the key's format: because it doesn't look like an Anthropic API key, Claude Code never sends the request that checks fast mode availability. With no previous successful result in its cache, it concludes that fast mode can't be used. The variable that fixes this case is `CLAUDE_CODE_SKIP_FAST_MODE_NETWORK_ERRORS`, set to `1`. In PowerShell:

```powershell
$env:CLAUDE_CODE_SKIP_FAST_MODE_NETWORK_ERRORS = "1"
```